When several credentials are available at once, the Anthropic SDK uses only the highest-ranked one it finds. Ranked last is the active profile, taken from `active_config` in the configuration directory or else the profile called `default`. The Workload Identity Federation environment variables beat it, and a profile named in `ANTHROPIC_PROFILE` beats those. Higher still are `ANTHROPIC_API_KEY` and `ANTHROPIC_AUTH_TOKEN`. An API key, access token or credentials passed to the constructor override everything else. This five-level ranking is the SDK's credential precedence.